Whole-funnel attribution of pipeline to Common Room activity isn't possible yet, because the rows recording rep actions have no filter for account, contact or domain. Extrapolating from a sample and reporting the estimate as a total is never an acceptable workaround. Both points come from the Common Room plugin's roi-attribution skill, which directs Claude to disclose the gap at the start whenever a question requires whole-funnel attribution and to propose the nearest available path.